Snowflake, according to Anthropic's customer case study, gains two things with Claude in terms of reach and speed. It enhances delivery of data in natural language for more than 10,000 global enterprises. It also accelerates time-to-insight, meaning how quickly users get answers from their data, with Claude running on Snowflake's governed customer data.